**Raw audio callbacks: `onMixedAudioRawDataReceived` and its siblings**

`onMixedAudioRawDataReceived`, `onOneWayAudioRawDataReceived` and `onSharedAudioRawDataReceived` are the three raw audio callbacks of `IZoomVideoSDKDelegate` in the Zoom Video SDK for Windows. Each delivers an `AudioRawData*`. The first carries mixed audio from all participants, the second carries audio from a specific user and also receives that `IZoomVideoSDKUser*`, and the third carries shared audio.

```cpp
void onMixedAudioRawDataReceived(AudioRawData* data) override {}
void onOneWayAudioRawDataReceived(AudioRawData* data,
                                  IZoomVideoSDKUser* user) override {}
void onSharedAudioRawDataReceived(AudioRawData* data) override {}
```